**`{}` and deleted keys in `ant apply` files**

`{}` is not a dependable way to reset a nested key in a Claude Managed Agents file, and deleting the key is not either. For something like a toolset's `default_config` or the `permission_policy` inside it, the Anthropic CLI's `ant apply` (2.18.0 or later) needs the full wanted value, even the default. After a deletion it can report no change and keep the old value, and any other update to that resource can then reset the key to its default without the plan showing it.

```yaml
tools:
  - type: agent_toolset_20260401
    default_config: {permission_policy: {type: auto}}   # full value, written out
```